**Which Go SDK release added a given Claude model?**

Developers checking whether their copy of anthropic-sdk-go includes a particular model can go by two dates. The release of 2026-11-09, numbered 2.8.0, brought a pair of models, `claude-fable-5-2` and `claude-mythos-5-2`. The release of 2026-10-07, numbered 1.79.0, delivered typed computer and browser toolset tool calls and introduced `claude-haiku-5-5` to the Anthropic Go SDK.